**Exam question with model answer: ranking six documents**

*Question.* Claude Platform's embeddings guide includes a quickstart that uses Voyage AI's `voyage-4` model through the `voyageai` Python package. Its corpus has six one-sentence documents, in this order: the Mediterranean diet, photosynthesis, 20th-century electronics, rivers, an Apple conference call, and Shakespeare. The query is "When is Apple's conference call scheduled?". (a) Outline the retrieval procedure. (b) Justify the scoring code below, where `doc_embds` holds the document vectors and `query_embd` holds the query vector. (c) State the result.

```python
import numpy as np

similarities = np.dot(doc_embds, query_embd)
retrieved_id = np.argmax(similarities)
print(documents[retrieved_id])
```

*Answer (a).* An embedding is a numerical representation of text that lets semantic similarity be measured. All six documents are embedded first. The query is embedded second. A nearest neighbor search then uses distance in the embedding space to choose the most relevant document.

*Answer (b).* Voyage AI embeddings are normalized to length 1, which makes cosine similarity and the dot product identical. The code can therefore use `np.dot` with no extra normalization, producing one score per document. `np.argmax` yields the index of the largest score, and that index selects the text to print.

*Answer (c).* With `voyage-4`, the quickstart prints the fifth document. It says that Apple's call on fourth fiscal quarter results and business updates is scheduled for Thursday, November 2, 2023 at 2:00 p.m. PT / 5:00 p.m. ET.